A fourth backup model, or a key such as `system` placed on a backup model's entry, makes the Claude API answer with a 400 error. The limit is 1–3 entries, and their keys can only be `speed`, `output_config`, `thinking`, `max_tokens` and `model`. Repeats aren't allowed either: uniqueness is judged after aliases resolve, against the other entries and the requested model. Choices must come from the requested model's permitted fallback models, and they are tried once apiece, first to last. These are the rules for a `fallbacks` list in the server-side fallback beta.